Testing the type of a message stream, passing a stream argument to a parse call, and running tool-runner compaction on the client side are all things that `anthropic` Python SDK 0.x code may do and that the 1.x upgrade affects. The type tests look like this when `obj` is a message stream:

```python
isinstance(obj, Stream)
isinstance(obj, AsyncStream)
```

The parse case appears as `messages.parse(stream=...)`. The client-side compaction case is found by searching for `compaction_control`.